"If unsure, ask for clarification before proceeding" is the rule that governs uncertainty in the AcmeBot role prompt, an example Anthropic gives of keeping Claude in character as an enterprise chatbot. The rule fixes an order: clarification comes first, then the work. A scenario guideline further down the user turn shows what the request can sound like when the unclear thing is a document:

```text
- If unclear on a doc: "To ensure accuracy, please clarify section 3.2..."
```